A book publisher sets up a Claude project for every title in production. Once a book goes to print, an IT developer adds its project to a removal list, and the list keeps growing because no script acts on it.

For projects in the new projects experience, the Compliance API can do the removal. On December 11, 2026, it gained the ability to delete those projects and their files.

The cleanup job needs two steps in a fixed order. First, export whatever the editors must keep. Only then send the delete. The order matters because deleting such a project also deletes its remote sessions, and chats that continue in those sessions can be affected. An editor who is still discussing jacket copy in one of those chats could feel the deletion, so check the list with the team before the job runs.